**Q: Where do I see auto mode's rules in Claude Code?**

Open the permissions screen with this command:

```
/permissions
```

Then go to the Auto mode tab. Claude Code 2.1.246, released on August 25, 2026, added that tab for viewing and editing the auto mode classifier rules, which are the rules that auto mode's classifier works from. The tab is not read-only: you can inspect the rules and change them in the same place. If `/permissions` shows no Auto mode tab, run `claude --version` to see which version you have installed, because the tab arrived in 2.1.246.